**Q: I ran `claude` in my dev container and picked the Anthropic sign-in. The browser logged me in and then showed a `localhost` connection error. On a teammate's machine no browser opened at all. Are we stuck?**

No, and the same manual route fixes both cases. Look at the container terminal where Claude Code is waiting: a login URL is shown above the paste prompt. Copy that URL into your browser and sign in there. The browser then displays a code, which you paste into the terminal's prompt.

These steps apply to the Anthropic sign-in, which uses a Claude or Anthropic Console account. With Amazon Bedrock, Google Cloud's Agent Platform or Microsoft Foundry, Claude Code uses your cloud provider credentials instead.